**Human in the loop for MCP tool invocations**

The human-in-the-loop recommendation in the Model Context Protocol (MCP) specification, version 2026-07-28, says that a person able to deny tool invocations SHOULD always be present, for trust and safety and for security. Tools are operations that servers expose for a language model to call. Applications SHOULD support this oversight in three ways: provide UI that makes clear which tools are exposed to the AI model, insert clear visual indicators when a tool is invoked, and present the user with confirmation prompts for operations.